**Consent rules for `sshClientPath`**

`sshClientPath`, the Claude Desktop on 3P key that names the OpenSSH program for SSH sessions, is marked as requiring consent. A value delivered by a bootstrap server, a server that returns configuration to the app, applies only after the user approves it, unless machine-scoped device management set that server's address. The `trustBootstrapDelivery` key overrides this default. Values from an MDM profile, the local configuration file or the Enterprise Admin Console need no approval. If a bootstrap server or the Admin Console delivers configuration, set `sshClientPath` there as well, since the MDM profile's value alone has no effect.